A company with a particular modality may look for validated targets where the incumbent drugs have liabilities that this modality could address. DrugBank's Claude marketplace listing calls such targets modality-fit targets and lists discovering them as one of its uses. The search can be run in Claude with the DrugBank plugin, which requires an active Biopharma OS account.